A `tool_decision` event reporting `"reject"` with `source` `"config"`, and with no `claude_code.safety_event` sharing its `tool_use_id`, is the pattern to look for in Claude Code's OpenTelemetry data when finding calls refused because nobody could answer a prompt with no category. Such a prompt is one whose check no safety event `category` value names. These refusals happen in a `-p` run that has neither `--permission-prompt-tool` nor `--permission-prompts none`. The method applies to v2.1.307 through v2.1.311, the versions that send safety events; v2.1.312 and later send none.